Mike Chu, co-founder and engineering lead of the visual AI workspace Cove, named two key differentiators for Claude: its large context window (the amount of input a model can take in at once) and prompt caching (reusing a stored part of a prompt). "Claude's larger context window allows for nuanced steering of responses in a cost-effective way," he said. Chu added that Cove cached about 70% of its prompt, mostly examples. Cove ran on Claude 3.5 Sonnet and Claude 3 Haiku.